**Q: Am I right that baseline.jsonl in the Claude Cookbooks latency optimization results is the run without prompt caching?**

Yes. None of the requests behind the lines of `baseline.jsonl` carried `cache_control`, and the `caching` field on those lines says "off". That sets it apart from `sweep.jsonl` in the same `latency_optimization/results` folder, where every line ran with prompt caching on.

The baseline file is also much smaller in scope. It covers 1 setting over 3 rounds, with 462 task attempts run. All 462 count, because the exclusion rules left none out. The notebook's Prompt caching section uses the `caching` field to compare the baseline with and without caching.